Couples using a wedding-planning site wait longer than they'd like while an assistant built on Managed Agents looks up florists and venues. The developer hunts through the agent's configuration for a way to make Claude skip its reasoning entirely and finds nothing.

No such option exists on that product. Thinking is always on in Managed Agents, so it cannot be turned off. The control to reach for is effort: lower the effort on the agent's model to get faster or cheaper responses, while Claude can still think about the rare hard request.

Only the Messages API turns thinking off, and only on select models, by setting `thinking.type` to a value that the model accepts. If the site had a small standalone task, such as labeling a guest's RSVP, a direct Messages API call to Claude Haiku 5.5 could send `thinking={"type": "disabled"}` in Python at `high` effort or lower.